`x-should-retry: false` on a failed upload response from the Claude Platform Plugins API only warns against repeating the request without a check. It does not cancel the checks for whether the upload was stored. After Create a plugin, you still send the create again and read the response. After Create a version, you still list the plugin's versions and compare them with the `latest_version_id` you recorded before uploading.